Priya, an advisor at a firm where several people handle new relationships, is preparing an update for a prospect. She worries that an AI-drafted note might name the wrong colleague or promise a delivery date she never agreed to. The "What to Expect" template in the prospect-intake skill of Anthropic's Claude for Financial Advisors plugin addresses this in its third section, which has two fields:

```markdown
## 3. Who You'll Hear From, and When
**Point of contact:** [name — ask the advisor, don't invent] · **Timeline:** [advisor-provided timeframe — ask the advisor, don't invent]
```

Both placeholders carry the same instruction to Claude: ask the advisor and do not make anything up. The contact's name and the timeframe therefore have to come from Priya, who supplies the person the prospect will hear from and when.